Dmitri runs developer relations for a weather data company and looks after the sites where customers read its API documentation. Before adding anything to Claude, he wants to know precisely which operations would be available for those sites and for the products presented in them.

The Swagger listing in the Claude marketplace names its tools. Four concern documentation portals:

```
list_portals
get_portal
create_portal
update_portal
```

Seven concern portal products:

```
list_portal_products
get_portal_product
create_portal_product
update_portal_product
delete_portal_product
publish_portal_product
list_portal_product_sections
```

Comparing the two groups answers his question. Portals and portal products each have list, get, create and update tools. Portal products additionally have `delete_portal_product`, `publish_portal_product` and `list_portal_product_sections`, and the four portal tools include no delete or publish counterpart. These tools sit alongside the listing's statement that Swagger can create, manage and publish documentation portals.